Cowork scheduled tasks in a classic project (a claude.ai project that bundles chats, reported with `is_coordinated` set to `false`) are outside what the Compliance API can remove. Delete project does not delete them, and no other Compliance API endpoint does either. For a Claude Enterprise organization, the route to removing such a task runs through the user who owns it, who can delete the task in claude.ai.